**Q: Could someone show me real Python for creating a Claude Managed Agents session with the first prompt already in it? I'm also unsure what to pass for the environment.**

Create an environment first, then pass its ID, the agent's ID and a `user.message` event in `initial_events` to `client.beta.sessions.create`. Here `coordinator` is an agent created earlier, and the environment is an `anthropic_cloud` one with unrestricted networking. Both calls carry the `managed-agents-2026-04-01` beta header, and `initial_events` needs `anthropic>=0.118.0`.

```python
BETAS = ["managed-agents-2026-04-01"]

env = client.beta.environments.create(
    name="curriculum-studio",
    config={"type": "anthropic_cloud", "networking": {"type": "unrestricted"}},
    betas=BETAS,
)
session = client.beta.sessions.create(
    agent=coordinator.id,
    environment_id=env.id,
    title="Unit plan: water cycle, grade 7",
    initial_events=[
        {
            "type": "user.message",
            "content": [
                {"type": "text", "text": "Plan a one-week unit on the water cycle."}
            ],
        }
    ],
    betas=BETAS,
)
```